**What the labels Claude A and Claude B stand for**

In Agent Skill authoring, Claude A names the Claude instance that acts as the expert. It works with the developer to design the instructions in `SKILL.md` and to refine them later. Claude B names a different instance, the agent that runs with the Skill loaded and puts it to the test by carrying out real tasks. The recommended development process keeps these two jobs apart, so one instance creates the Skill and other instances use it.